**Does the `[elapsed 252s]` marker always get its own text block?**

No. In Anthropic's elapsed-time technique for agents on the Claude API, the marker is a clock in whole seconds that ends the newest `user` message, and its placement depends on what that message holds.

On the first request, the clock is a separate text block that follows the task.

When the message carries tool results, the clock joins the text of the last tool result, at the very end and after a blank line. The text of a final search result would look like this:

```
Found 3 matching papers.

[elapsed 252s]
```

If the message holds several tool results, only the last one receives the clock. Anthropic's measured runs on Claude Opus 5.5 used this format.